Kenji is moving a large set of help articles to a new format. Each article has to be converted and then reviewed, and he dislikes the idea of a short article sitting idle until the longest one has finished converting.

A Claude Code dynamic workflow, in which Claude writes a JavaScript script that coordinates subagents, has a primitive for this:

```javascript
pipeline(items, stage1, stage2, ...)
```

`pipeline` runs each item through a sequence of stages independently. Article A can be in stage 2, under review, while article B is still in stage 1, being converted. This differs from `parallel([...])`, which waits for a whole batch of agents before the script continues. Because each of Kenji's articles depends only on its own earlier stage, he can describe that shape in his prompt and look for `pipeline` in the script Claude writes.